No API call answers a possible-misuse finding for platforms on Claude Models on Google Cloud (Google managed), because the Safety Cases API isn't offered there. Replies go through Cloud Storage. After investigating, the platform writes a JSON file named after the case's `id` into the same bucket where the case appeared, giving the path `gs://YOUR_BUCKET/review-responses/CASE_ID.json`. If 7 calendar days pass without that response file, Anthropic may take action. This procedure belongs to Enterprise Frontier Safeguards (EFS), which is in beta (Google Cloud calls it Preview).